# Briefing: The `zoom-meeting-sdk-electron` Skill

**What it is.** `zoom-meeting-sdk-electron` is a skill in the partner-built Zoom plugin, which is published in Anthropic's `knowledge-work-plugins` repository on GitHub. The file is `partner-built/zoom-plugin/skills/meeting-sdk/electron/SKILL.md`.

**When it applies.** The skill is meant for embedding Zoom meetings in an Electron desktop app by way of the Zoom Meeting SDK's Electron wrapper. Its description names five areas: the Node addon wrapper, JWT (JSON Web Token) auth, join/start flows, settings controllers and raw data integration.

**How it is declared.** The front matter, the block of settings at the top of the file, marks the skill as not user-invocable and lists six trigger phrases:

```yaml
user-invocable: false
triggers:
  - electron meeting sdk
  - zoom meeting sdk electron
  - embed zoom in electron
  - electron zoom bot
  - zoom node addon
  - zoom raw data electron
```

**A caution before writing code.** Feature support in the Zoom Meeting SDK for Electron is not uniform. The skill warns that it differs by platform and by version, and it says to check the module docs before implementation.

**What comes with it for diagnosis.** Under "Operations" the skill lists `RUNBOOK.md`, a 5-minute preflight and debugging checklist. Three troubleshooting documents accompany it:

| Document | Subject |
|---|---|
| `troubleshooting/common-issues.md` | Common issues |
| `troubleshooting/version-drift.md` | Version drift |
| `troubleshooting/deprecated-and-contradictions.md` | Deprecated features and contradictions |